**A date in the header blocks everything below it**

The template for a ski-resort concierge bot has a neat header with the resort's name, the bot's role and a "generated at" timestamp filled in on each request. Trail descriptions and lift policies follow. The developer flagged the end of that text for reuse, but each call is still handled from scratch.

Prompt caching in the Claude API requires stable content to physically precede volatile content in the rendered prompt. Caching is a prefix match, so a timestamp interpolated into the system prompt header makes everything after it uncacheable, regardless of any `cache_control` markers (the breakpoints that end a cached prefix).

The header should lose its timestamp so that the system prompt stays byte-identical:

```json
"system": [
  {"type": "text", "text": "<resort role, trails, lift policies>", "cache_control": {"type": "ephemeral"}}
]
```

If the bot needs the time, it belongs at the very end of the prompt.